**Must eval output live under `.claude/hillclimb`?**

*I've seen that path used for Claude app evals. Is it mandatory? We already have an output directory everyone's used to.*

It's the default for a fresh start and not a requirement. A new eval writes to `.claude/hillclimb/<flow>/baseline/`, with `<flow>` standing for the flow's directory. If the hillclimb loop is run later, it adds siblings under the same parent:

```
.claude/hillclimb/<flow>/baseline/
.claude/hillclimb/<flow>/v1/
.claude/hillclimb/<flow>/v2/
```

A results layout your team already likes can stay. The condition concerns content: each case must carry its full transcript, `usage`, cost and grade, and all four must come from the same model call. Check your existing directory against that list before keeping it.